A catering company's quoting agent keeps citing prices that look a season old. The developer suspects that an outdated price list was attached to the session, but his only record is a log his app wrote at upload time, and he doubts it.

Claude Managed Agents (beta) can tell him directly. Things attached to a session are session resources, and three calls handle the check and the fix:

```
GET    /v1/sessions/{session_id}/resources                 ListResources
GET    /v1/sessions/{session_id}/resources/{resource_id}   GetResource
DELETE /v1/sessions/{session_id}/resources/{resource_id}   DeleteResource
```

He lists the attached resources, fetches the suspect one by its ID, and removes it from the session if it is the stale list. In TypeScript and Python the methods are `list`, `retrieve` and `delete` on `client.beta.sessions.resources`, and the SDK supplies the `managed-agents-2026-04-01` beta header.